A coding agent for a game studio has Claude consult a second model for advice while long builds run in the background. The Messages API rejects its requests with a 400 error containing `cannot be used as an advisor in a request that uses async tools`.

Two features meet here. The background builds use async tools (the wait tool, a running result, or a late result), and the second opinion comes from the advisor tool. The error means that the advisor tool's `model` doesn't support async tools.

The developer can set the advisor tool's `model` to an advisor model that supports async tools, or remove the advisor tool from `tools`. Both changes need care mid-conversation: if `messages` have thinking blocks, either one can fail the prefix check that applies to thinking blocks. Removing the advisor tool also has conditions of its own in multi-turn conversations, which should be checked first.